An agent that uses Claude Mythos 5.2, 5.1, or 5 on the Claude API to keep talking during a slow tool call needs a different model family on Claude Platform on AWS, since none of the three is listed there. The choices on that platform are Claude Fable 5, 5.1, and 5.2; Claude Opus 4.8, 5, 5.5, and 5.6; Claude Sonnet 5, 5.5, and 5.6; and Claude Haiku 5.5. Those 11 models support the Messages API feature named async tools on Claude Platform on AWS.